**`BetaUserProfileEnforcementActionNextStep`**

`BetaUserProfileEnforcementActionNextStep` is a type in Anthropic's beta User Profiles API that gives the next step on an enforcement action, meaning an unresolved limit that Anthropic has placed on the entity a profile represents.

```
BetaUserProfileEnforcementActionNextStep = "verify"
```

The value `verify` means that the end user can clear the action by passing an identity check. More values may be added, and one that the caller does not recognize should be read as `null`.